`anthropic-ai/sdk` and `google/auth` are the Composer packages that PHP needs for the beta SDK client of Claude Models on Google Cloud (Anthropic managed):

```bash
composer require anthropic-ai/sdk google/auth
```

Ruby installs the `anthropic` and `googleauth` gems together:

```bash
gem install anthropic googleauth
```

Rust adds `anthropic` with the `google-cloud` feature, plus `tokio` with two features of its own:

```bash
cargo add anthropic --features google-cloud
cargo add tokio --features macros,rt-multi-thread
```